An aquarium shop's back-office script asks an agent for a tank-cleaning rota. The owner wants to see only the written answer in the terminal, and the script should end when the agent stops. A Claude Managed Agents (beta) session sends reply text in `agent.message` events, each with a `content` list of blocks, and emits `session.status_idle` when the agent has stopped and is waiting for input. In Python, once the stream is open and the request has been sent inside it, a `match` on the event type covers both:

```python
for event in stream:
    match event.type:
        case "agent.message":
            for block in event.content:
                if block.type == "text":
                    print(block.text, end="")
        case "session.status_idle":
            break
```

Here `stream` comes from `client.beta.sessions.events.stream(session.id)`. The `block.type == "text"` check limits printing to text blocks, and `end=""` keeps Python from adding a newline after each one.